"Branch doesn't exist yet" is a message that can appear when you open a Claude Desktop session in the Claude Code CLI, the terminal-based `claude` command. It relates to cloud sessions in the app's Code tab, which run in the cloud instead of on your own computer. A cloud session can create Git branches that your local machine doesn't have, so the branch the session worked on may be missing when you move to the terminal. Fetching that branch locally resolves the problem.